**Attaching MCP servers to a Claude API request**

A single request to Claude's beta Messages API can make use of as many as 20 Model Context Protocol (MCP) servers. Each one is described by a `url`, a `name` and the fixed `type` value `"url"`. A definition may add an `authorization_token`, and it may add a `tool_configuration` containing the boolean `enabled` and the string array `allowed_tools`. These definitions are passed together in the `mcp_servers` array of the request body.

```json
"mcp_servers": [
  {"type": "url", "name": "docs", "url": "https://example.com/mcp"}
]
```